Sharing is available for plugins made with **Create with Claude** when the creator is on a Team or Enterprise plan. A plugin packages skills, commands, and connectors, and one created this way in claude.ai or the Claude desktop app starts out on its creator's account. From the plugin's page, the creator can share it with specific people or with the whole organization. Reaching the whole organization means publishing the plugin to the organization's library.